**More agents do not mean a larger skill allowance**

Adding a second or third agent to a Claude Managed Agents (beta) session leaves the cap on skills where it was. Skills, the reusable resources that carry workflows, context and best practices, are counted once across every agent in the session. The figure that this count must stay within is the per-session maximum of 500 skills.